**I'm new to Claude Managed Agents. I used `create` for my agent and my session, so I tried `client.beta.sessions.resources.create` in Python to attach a resource. Why can't I find it?**

Session resources break the naming pattern: the method is `add`, not `create`. In the Managed Agents SDK (beta), Python and TypeScript share the name `client.beta.sessions.resources.add`. The Go SDK matches it with `client.Beta.Sessions.Resources.Add`, where most other Go resources use `New`.

Your guess was reasonable, since agents, environments, sessions and vaults are all made with `create` in Python. The rest of the session resource methods use the familiar names: `retrieve`, `update`, `list` and `delete`.